Priya builds software for a language school and wants a program on the school's Ubuntu server to enter an online lesson, report whether it got in, and leave when the lesson is over. She needs to know which calls handle that life cycle.

The Zoom Meeting SDK Linux reference in the partner-built Zoom plugin (GitHub repository anthropics/knowledge-work-plugins) lists them on the `IMeetingService` interface. `SetEvent(IMeetingServiceEvent*)` sets the meeting callback. `Join(JoinParam&)` joins a meeting, `Start(StartParam&)` starts one, and `Leave(LeaveMeetingCmd)` leaves. All four return an `SDKError`, the SDK's result code. Two query methods return other types: `GetMeetingStatus()` returns a `MeetingStatus`, and `GetMeetingInfo()` returns an `IMeetingInfo*`.

```cpp
MeetingStatus status = m_pMeetingService->GetMeetingStatus();
IMeetingInfo* info = m_pMeetingService->GetMeetingInfo();
```

Methods and types may vary by SDK version, so the reference advises Priya to check signatures in the SDK header files.